**Q: Besides init and join, what's on the top-level object in the Zoom Video SDK for Linux?**

The top-level object is the `IZoomVideoSDK` singleton, and the Zoom plugin's video-sdk skill in Anthropic's knowledge-work-plugins repository lists several more key methods on it. `addListener()` and `removeListener()` handle registration of event callbacks. `isInSession()` checks whether the client is currently in a session. `getSessionInfo()` gives access to the session, an `IZoomVideoSDKSession` holding session details and users. The `get*Helper()` family, such as `getAudioHelper()` and `getVideoHelper()`, gives access to the feature helpers, the objects that control your own streams and actions. The object also has `leaveSession(bool endSession)` and `cleanup()` for teardown.

```cpp
IZoomVideoSDKSession* session = video_sdk_obj->getSessionInfo();
IZoomVideoSDKAudioHelper* audio = video_sdk_obj->getAudioHelper();
```